An agency that needs to work within FedRAMP High (Federal Risk and Authorization Management Program) or Department of Defense Impact Level 2 starts on the Google Cloud side, configuring Assured Workloads for whichever of the two levels applies. From there it finds the models in the Vertex AI Model Garden and develops against the Vertex AI API endpoints. Anthropic gave this sequence on April 2, 2025 for getting started with Claude.